Contracts Analyzer and FHIR are two MCP servers in the Claude for Healthcare plugin that have no hosted URL. The README of the anthropics/healthcare repository lists each of them as "bundled with the plugin (local stdio)." They come with the plugin and run locally over stdio, unlike the plugin's five hosted servers, such as PubMed and CMS Coverage, which are reached at web addresses.